**`client.beta.environments.create` (Python SDK)**

`client.beta.environments.create` makes an environment for managed agents on Claude Platform. An environment defines the sandbox that the agent runs in, and the call takes a `name` and a `config`. The example below asks for a cloud environment with limited networking. Each session, meaning each single run of an agent, gets its own sandbox, and the files the agent writes go there.

```python
import anthropic

client = anthropic.Anthropic()

environment = client.beta.environments.create(
    name="line-counter-env",
    config={
        "type": "cloud",
        "networking": {"type": "limited"},
    },
)
```